A warehouse operator runs an agent that reconciles stock counts, and a scheduled job collects what the agent did. The job's author expected the request to wait until something new happened, so he wrote a loop with no pause. It now fires requests back to back.

His loop calls the polling endpoint of Claude Managed Agents, which does not wait. `GET /v1/sessions/{id}/events` is an ordinary paginated GET: it returns immediately with a page of the session's event list. It is not a long-poll, meaning a request that the server holds open until new data exists.

Two query parameters control it. `limit` defaults to 1000, and `page` selects the page:

```
GET /v1/sessions/{id}/events?limit=1000
```

The job has to set its own pause between requests. If he wants real-time delivery, the separate endpoint `GET /v1/sessions/{id}/events/stream` provides it through Server-Sent Events.